**Q: I'm on a company plan and can't get Claude Code to use an artifact template. What should I check?**

Start by confirming that artifacts are available in your Claude Code session, since every template depends on that. On Team and Enterprise plans, the template must also be turned on for your organization. If it's off, ask an Owner to turn it on under **Organization settings > Artifacts** on claude.ai. On Enterprise plans with custom roles there is one more condition: your role must include the template. Some templates have extra requirements too. Docs and Sheets need the Claude Docs connector, and starting the Design template with `/design` needs Claude Code v2.1.265 or later.